Gardeners rate the answers in a plant-care app, and the product manager wants those ratings grouped by the model that actually wrote each one. Right now the code stores whichever model name it put in the request, and that can be wrong once backups are configured.

The app uses server-side fallback on the Claude API (beta, header `server-side-fallback-2026-07-01`), which lets another model answer after the requested one refuses. Two fields in the response settle the question. The top-level `model` names the model that produced the returned message, so that value belongs next to the rating. To tell whether a fallback model ran at all, look in `usage.iterations` for an entry whose `type` is `fallback_message`.

A reply from the requested model is easy to recognize. Its `content` has no `fallback` blocks, and its `usage.iterations` has no `fallback_message` entry.